AI Fluency for Scientists (beta) is a course on Claude Academy. It is a structured program that teaches scientists how to approach their work in an AI-fluent way. The course contains 40 lessons and takes about 3 hours in total. It is labeled beta, and finishing it does not earn a completion badge.